A product manager at a consultancy wants a research assistant in a web chat now and in Slack later, without having the core rewritten for each place.

The Managed Agents: Chat SDK quickstart in Claude Quickstarts (GitHub repository anthropics/claude-quickstarts) shows such a design. It is a browser chat app powered by Claude Managed Agents and Vercel's Chat SDK, and it pairs each conversation with its own persistent Managed Agents session. In the app, a research analyst investigates with web search and streams its brief token by token, while a live feed displays the tool calls. Moving to another surface means swapping the Chat SDK adapter: the same handler runs on Slack, Teams, Discord, Telegram, or WhatsApp.